Within 48 hours, an advisor should follow up with a prospective client, sending the proposal together with a clear next step. No investment proposal is to be presented to prospects until compliance has reviewed it. The follow-up advice and the review requirement both come from the investment-proposal skill, which Anthropic publishes in the meeting-prep-agent plugin of the GitHub repository anthropics/financial-services.